**Audio from Claude stutters or drops**

Broken-up speech from Claude points to three things worth checking on the listener's side. One is the network, since an unstable connection works against spoken responses. Another is other open apps that may be consuming a lot of system resources, which can be closed. The third is the battery level, because handling voice draws more power than handling text does. Those checks make up the fix for choppy audio in Claude voice mode, available in beta on Claude Mobile, Claude Desktop, and the web.